First sales in days rather than weeks were within reach for new entrepreneurs on Shopify, according to Anthropic's customer case study on the company. The same account said merchants could carry out complex data analysis by conversing naturally, where such work had previously needed technical training. Both results were attributed to Shopify's Claude-powered commerce assistant, Sidekick.